Claude Managed Agents, a beta that uses the `managed-agents-2026-04-01` header, can run agent code in a `limited` cloud sandbox, and the Claude API rejects some of the calls made from there. Any team whose `limited` sandbox code calls the Claude API therefore has a migration to carry out. The schedule is set by December 14, 2026: before that date the API accepts many of the affected calls, so they should be moved out of the sandbox ahead of it, including those that currently return a normal response.